**Why a widget's call never reached the server**

Diego's expense-report widget has a button that calls a second tool on his MCP server. In the MCP Inspector web client the click returns error `-32602`, and his server's logs show no request at all.

The Inspector's Apps tab hosts MCP Apps (tools that carry UI) and enforces each app's grants. It refuses a view's `tools/call` with `-32602` before the call reaches the server in two cases: the tool's `_meta.ui.visibility` excludes `"app"`, or the server does not list the tool. Diego should check that his server lists the second tool and that its `_meta.ui.visibility` does not exclude `"app"`.

The host also polices navigation. A frame that tries to navigate away from the document the host loaded is removed, and the host shows why.